# Design note: what an LLM gateway does to Claude Code auto mode

**Context.** In Claude Code's auto mode, the server checks actions such as shell commands inside the session's model requests. A gateway or proxy between Claude Code and the API can break that exchange in either direction.

**Failure: the checks don't get through.** A gateway that strips or rewrites request headers, discards request fields it doesn't know, or edits responses keeps the server from receiving the request for checks or keeps Claude Code from receiving the results. The user can then see a notice that the session "isn't eligible", and the notice names the gateway when the configuration or the responses reveal it.

**Failure: the results arrive damaged.** When the gateway truncates responses or reshapes the results so Claude Code can't read them, no notice appears. The user gets denials with no verdict.

**Impact today.** Behind a gateway, approval prompts or denials can already stand in for Claude Code's own classifier requests, and no value of `CLAUDE_CODE_AUTO_MODE_SERVER` prevents that.

**Impact from February 16, 2027.** Users behind a gateway that doesn't forward what the checks need must approve the actions auto mode would check, or Claude Code denies them. The same holds for sessions on a non-Claude model, which Anthropic doesn't support, and for regions without the checks yet. Shell commands that change something are among the affected actions. Read-only actions and most edits in the working directory continue without asking, protected paths excepted.

**Requirement.** Forward the `anthropic-beta` header and the `safeguards` body field unchanged (on the Amazon Bedrock InvokeModel format, the `anthropic_beta` body field replaces the header). Return responses and streaming events without dropping fields or rewriting tool-use IDs, and keep `safeguard_results`.